**Since `httpx2` is API-compatible with `httpx`, can't I keep handing my existing `httpx.Client` to the Anthropic SDK?**

No. The two libraries offer the same classes and behaviour, but the `anthropic` Python SDK 1.x needs the `httpx2` versions of the HTTP objects you pass in. An old-`httpx` client given as `http_client=` raises `TypeError` at construction.

The requirement covers:

- `Timeout` and `Limits`
- transports: `HTTPTransport`, `AsyncHTTPTransport`, `MockTransport`
- whole clients: `Client` or `AsyncClient` passed as `http_client=`

Build the object from the new package:

```python
import httpx2
from anthropic import Anthropic

client = Anthropic(http_client=httpx2.Client())
```

Tests count too, so a `MockTransport` fed to the SDK also comes from `httpx2`.